**Q: All I got from my Claude export was a tiny file named manifest.json. Where are my conversations? Is the export broken?**

It isn't broken. When a Claude data export downloads only a small `manifest.json` file, that file holds the links to your actual data. Open it to find them. Make sure you're signed in to the same Claude account that the export belongs to, then work through the links one by one. Wait for each file to finish downloading before you open the next link, and avoid launching them all together.